**Can a fresh session inherit the model's reasoning? Claude Mythos 5.1 worked through a long debugging problem and I'd like to paste its thinking blocks into a new conversation.**

That won't work. Claude Mythos 5.1 has preserved thinking, so the Claude API ties each `thinking` block to the conversation that produced it, and reasoning can't be carried into a new one. A block from another conversation fails as `kind=unrelated` / `pattern=foreign_prefix`.

You have two options. A branch that replays the history unchanged up to the fork point keeps the thinking. Anything else has to start from a summary, so write up the debugging findings as a plain user message and open the new conversation with that, leaving the old thinking blocks out.